A token endpoint that insists on a client secret won't suit Claude acting as a public client with a Client ID Metadata Document (CIMD), the scheme where its `client_id` is an HTTPS URL. Requests in that mode are PKCE-only, and the connector's authorization server has to accept them. Listing `private_key_jwt` in the authorization server metadata opens another route, because Claude can then offer a second metadata document that is confidential. The public-client mode is the one identified by `token_endpoint_auth_method: "none"`.